**Why a busy Slack channel uses more Claude Tag budget**

The extra cost in a high-traffic channel doesn't come from Claude reading messages, which is unbilled. It comes from the working sessions that Claude Tag begins unprompted when it follows everything posted, and a mention-only channel has fewer of those. Where the traffic is heavy and the benefit small, an admin should reduce those self-started sessions before adjusting the spend limit. The way to do so is setting How Claude participates to "Only when @-mentioned".